**`client.beta.sessions.update` with a new budget (Python)**

`client.beta.sessions.update` in the Python SDK changes the spend cap of a budgeted Claude Managed Agents (beta) session. It takes the session ID and a `budget` object whose `type` is `"limit"`. The `amount` is a string holding a whole number of US cents, so `"500"` means $5. Here `session` is a session created earlier with a budget, and the returned object reflects the new cap.

```python
updated_session = client.beta.sessions.update(
    session.id,
    budget={
        "type": "limit",
        "max_list_cost": {"amount": "500", "currency": "USD"},
    },
)
print(updated_session.budget.max_list_cost.amount)  # 500
```